A platform architect must support many automated workers running around the clock and wants each one limited to what its job requires. Balyasny Asset Management built an internal platform for this, called BAMAgent, which securely deploys agents into approved enterprise workflows. Chief AI Officer Charlie Flanagan described its access principle in an Anthropic interview published September 17, 2026: "It gives agents the tools and systems they need, but only those tools and systems." As of that interview, he said, the firm had been building BAMAgent for six months, and it supported thousands of autonomous agents working 24/7. Flanagan presented the platform as the firm's response to more capable agents taking longer-running, multi-step actions, which he said makes governance more important.